**One API, two ways to use Claude**

*Honest question from a backend dev: if I want Claude working as an agent in a sandbox, do I need a separate product from the API I already use to send messages?*

You reach both through the same Claude API at `https://api.anthropic.com`. Direct model access means your code sends messages to Claude, which is what you do today with the Messages API (`POST /v1/messages`). The second option is Claude Managed Agents, the managed agent infrastructure, where your code runs agent sessions in managed cloud sandboxes. A session is created through the Sessions API with `POST /v1/sessions`. Note that the Sessions, Agents and Environments APIs behind Claude Managed Agents are in beta, and beta features are accessed through beta headers.